**One of my Claude Code plugin eval cases keeps failing and I don't want to pay for the entire suite every time I tweak it. Can I rerun only that one?**

Yes. Give `claude plugin eval` the path to that case's file instead of the plugin root. Either the case's `prompt.md` or its `case.yaml` works as the target. Here the path is illustrative:

```bash
claude plugin eval evals/changelog-from-diff/prompt.md
```

Only that case runs, and the plugin that encloses the file is loaded for it, so you don't have to name the plugin separately. Since every eval run is a model call counted against your plan's usage or API bill, targeting one file keeps the cost of iterating lower than running the whole suite.